Couples chat with a wedding-planning assistant for months, and threads about venues, caterers and seating grow very long. The developer, who runs it on Claude Fable 5.1, wrote a function that swaps the oldest twenty messages for a short recap while keeping the newer turns and their thinking blocks.

Summarizing older turns in place like this has two costs on the Claude API. It fails the prefix check, which passes a thinking block (the model's reasoning within an assistant turn) only while the system prompt, the tool list, and every earlier message are unchanged. It also invalidates the prompt cache from the changed point onward.

Server-side compaction or context editing should do the trimming instead. The app then keeps its history append-only: it adds each assistant turn exactly as the API returned it and leaves earlier turns alone between requests.